**Server-side fallback at a glance**

Server-side fallback has the API take a refused request, retry it on another model, and return one response to the caller. Its status is beta, and its beta header is:

```
server-side-fallback-2026-07-01
```

Two platforms offer it, both in beta: the Claude API and Claude Models on Google Cloud (Anthropic managed). The feature carries no extra charge, and each attempt is billed at the prices of the model that ran it.